The Claude API's beta Update Federation Rule endpoint (`POST /v1/organizations/federation_rules/{federation_rule_id}`) authenticates callers with an OAuth access token that carries the `org:admin` scope. There are two ways to get such a token: run the command below, or obtain it from a workload identity federation rule. An Admin API key will not work for this endpoint.

```bash
ant auth login --scope org:admin
```